Splitting a Slack channel's combined Claude Tag guidance back into its parts takes separate lookups: a stored-values read for the channel, another for the workspace, and claude.ai for the organization's Slack defaults. The Claude Tag API (a beta for Claude Enterprise organizations) reports who contributed and in what order, broadest level first, but not where each contribution ends. That report is the source for `instructions`, a list rather than a single object. It's empty when nothing contributes, and in a stored-values read it can name only the channel or workspace itself.